**Some requests from Claude reach our connector without `idp_hint=claude`. Is that an error, or do we handle them differently?**

It's normal. The parameter is absent when a person chooses **Use a different login**, and some people never see Claude's dialog box at all. If the person isn't logged in to your product, show your login page. From there, a click on the Claude sign-in button starts your sign-in request to `auth.claude.com`, while any other login leads to your permission screen.

That page needs the Claude button next to your other options, since people who signed up with Claude have no password with you and depend on the button to return. Keep the page working for everyone who lands on it. Signing in with Claude is in beta.